If your token function runs once for every call to Claude Models on Google Cloud (Anthropic managed), the SDK client is behaving as designed: it asks each time, and your code owns caching and refresh. Only the Go client holds on to a token until expiry, using the `oauth2.TokenSource` passed as `TokenSource`. The mechanism is the token provider, supplied at client creation as `token_provider` in Python, `tokenProvider` in PHP, `bearerTokenProvider` in TypeScript, `.bearerTokenSupplier()` in Java, `GoogleCloudClientOptions.TokenProvider` in C#, and `Auth::token_provider()` in Rust.